A skill-bundle plugin is a Claude Code marketplace entry that declares skills directly. It applies when a plugin's source repository ships skills as `SKILL.md` files but has no `.claude-plugin/plugin.json` manifest. According to the anthropics/claude-plugins-official README, the entry sets `strict` to `false` and lists the skills in an explicit array:

```json
"strict": false,
"skills": [
  "./skill-a",
  "./skill-b",
  "./skill-c"
]
```